# Troubleshooting: the simulator pane uses the wrong Xcode

**Applies to:** the iOS Simulator pane (public beta) in Claude Code Desktop on macOS, on a Mac with more than one Xcode installed.

**Symptom.** You have two installs, for example Xcode 26.x alongside Xcode 27, and the pane that shows your app in Apple's iOS Simulator isn't using the one you want.

**Cause.** The pane follows whichever install the `xcode-select` tool points at.

**Diagnose.** Print the current selection in Terminal:

```bash
xcode-select -p
```

You get the path to the selected install's Developer folder. A result of `/Applications/Xcode-26.4.app/Contents/Developer` means the pane is tied to `Xcode-26.4.app`.

**Fix.** Select the install you want by its path. If it lives at `/Applications/Xcode-26.4.app`, the command is:

```bash
sudo xcode-select -s /Applications/Xcode-26.4.app
```

Afterwards, quit Claude Desktop and open it again so that the pane uses the newly selected Xcode.

**Where to find the devices after switching.** The pane's devices are simulated iPhones and iPads, not physical hardware, and the place where you manage them depends on the Xcode version:

| Xcode version | Where simulator devices are managed |
|---|---|
| Xcode 27 | Device Hub |
| Xcode 26 and earlier | **Window > Devices and Simulators** |

Moving from Xcode 27 to 26.4 therefore means looking under the **Window** menu instead of in Device Hub.